interview-week is the skill in the Greenhouse plugin for Claude that shows a recruiter's or coordinator's interview calendar from Greenhouse. It covers the next 7 days, arranged by day and time. Each entry gives the candidate, the req (job requisition), the interview and its status, and the calendar also shows who is on each panel.